**Claude's reply includes the SVG source in a fence, and my runner also saves it as a file attachment on that turn. Will reviewers see the drawing twice?**

They'll see it once. The full viewer in the `/claude-api hillclimb` eval workflow follows a rule of one slot per artifact. A fenced `html`, `svg` or `json` block in an assistant turn normally gets a "> Render" toggle, but when the turn has `attachments`, the viewer suppresses that toggle for fenced blocks in the turn's text.

```json
{"role":"assistant","content":"...","attachments":[{"kind":"svg","ref":"v2/out/case_3.svg"}]}
```

With this trace turn, the drawing renders below the turn and the response text stays plain source. Put the output in `attachments` once.